`anthropic.ToolInputSchemaParam` fills the `InputSchema` field of an `anthropic.ToolParam`, the tool definition used in a manual tool-use loop with the Claude Go SDK (`github.com/anthropics/anthropic-sdk-go/v2`). Its `Properties` field is a plain `map[string]any` with one entry for each input, so it needs no struct tags. The same `ToolParam` also carries `Name`, a plain string, and `Description`, which is set through `anthropic.String(...)`.

```go
multiplyTool := anthropic.ToolParam{
    Name:        "multiply",
    Description: anthropic.String("Multiply two integers"),
    InputSchema: anthropic.ToolInputSchemaParam{
        Properties: map[string]any{
            "a": map[string]any{"type": "integer"},
            "b": map[string]any{"type": "integer"},
        },
    },
}
```